**Claude Code cloud sessions run in the cloud, so they're under remote sessions, right?**

*I can't find them in the Compliance API, and our Claude Code scheduled task runs are missing too.*

Usually they aren't there. Neither Compliance API endpoint family, local (sessions on users' machines or in add-ins) or remote (sessions in the cloud), returns Claude Code cloud sessions. The exception is a cloud session that belongs to a project in the new projects experience, whose coverage is in beta.

Your scheduled runs are missing for the same reason: every run of a Claude Code cloud scheduled task is itself a Claude Code cloud session. The session endpoints can return a run that belongs to such a project, and the `project_ids[]` filter is the relevant parameter for that case.